**Which contract covers my use of Claude at work, and how do I find out what it says? I'm a regular member on our Enterprise plan.**

The agreement between Anthropic and your organization governs your use of a Claude for Work plan account, on Enterprise and Team plans alike. For details of that agreement, contact your organization's Primary Owner, the designated person who manages members' Work accounts and their associated data.

Anthropic's consumer documents are no substitute for it. The Consumer Terms of Service and the Privacy Policy do not apply to use of the Claude for Work plan where Anthropic acts as the data processor.